**Do structured output bugs depend on the Claude model version?**

*Enum in my schema, older Claude model, and the returned value has different capitalization from what I listed. Is that a known thing?*

Yes, if the model is Claude 5.5 or earlier. Structured outputs (Claude API responses constrained by a JSON schema) have some problem causes that differ on Claude 5.5 and earlier models, and enum values with different capitalization are one example.

Start your debugging by noting which model the request used. On Claude 5.5 or an earlier model, include those version-specific causes in what you check, since general structured output troubleshooting doesn't describe all of them.